**Reading organization details for an authenticated key**

An API key used with the Claude API is associated with an organization, and a program holding that key can ask the API for information about it. The request for this job is a `GET` to the path `/v1/organizations/me`. Whichever key authenticates the call, the information that comes back concerns that key's organization. Anthropic's API reference names this endpoint Get Current Organization.

```
GET /v1/organizations/me
```